A risk in a trial-forecast report is stated well enough only when the reader can say, in a single sentence, what would go wrong in the trial. The same set of rules wants each sentence to hold one idea and to name who acts ("we estimate", "the sponsor registered"), using verbs rather than nominalisations. It excludes rhetorical questions along with padding adverbs like "importantly", "notably" and "critically". The rules belong to `prompts/STYLE_GUIDE.md`, the report style guide of the clinical-trial-forecast skill in Anthropic's life-sciences repository.